The browser toolset members `file_upload` and `javascript_exec` start switched off in Anthropic's Python and TypeScript SDKs, where the browser toolset class is in beta. A member is one action that Claude can call on your browser driver. Turning on either of these two requires a `confirm` callable, the function that approves or refuses calls. If you enable one and pass no `confirm`, the toolset constructor raises a configuration error. TypeScript has one exception: `confirm: null` avoids that error, and the SDK then refuses every call to any member.